**How can I find out whether our interview loop missed something we were supposed to assess?**

Add "which competencies weren't covered" to your debrief prompt in Claude Cowork. That request makes Cowork check the interviewer scorecards against the competency rubric in your working folder, the folder it reads from. The resulting brief shows the panel where it would be deciding without evidence.

This depends on including your criteria with the data. Keep the rubric and the interview plan in the same folder as the scorecards, so that both convergence (where interviewers agreed) and gaps are measured against the bar you set for that particular role.